For a company hackathon at a music-streaming service, the organizer is drafting a setup sheet so that each team can call Claude through the company's AWS account in its preferred language. Every team needs the SDK client for Claude Platform on AWS, which is in beta. The install commands differ by ecosystem:

```bash
# TypeScript
npm install @anthropic-ai/aws-sdk

# C#
dotnet add package Anthropic.Aws

# Go
go get github.com/anthropics/anthropic-sdk-go/v2/aws

# PHP
composer require anthropic-ai/sdk aws/aws-sdk-php

# Ruby
gem install anthropic aws-sdk-core

# Rust
cargo add anthropic --features aws
cargo add tokio --features macros,rt-multi-thread
```

PHP and Ruby each install two packages in one command, the Anthropic SDK and an AWS library. Rust takes two commands: `anthropic` with the `aws` feature, then `tokio` with `macros` and `rt-multi-thread`. Once installed, the client signs requests with SigV4, builds the base URL from the region, and sets the `anthropic-workspace-id` header.